**I just installed Claude for Manufacturing. Do I need a special command to get it to make CAD variants, or can I simply ask?**

You can simply ask. The design-space-explore skill, which generates variants of an existing Autodesk Fusion model, is meant to be used when someone says things like "explore the design space," "generate variants," "try different wall thicknesses," "run a parameter sweep," or "vary this and see what happens." That matches how the whole Claude for Manufacturing plugin is meant to work: its README says you describe what you need and the right skill picks it up. You do still need Fusion running on the desktop with your base model open, because the skill acts on that open document.